Cells measured by ATAC-seq alone lack RNA expression, and cells measured by RNA-seq alone lack accessibility values. A trained MultiVI model, the joint RNA and ATAC model in the scvi-tools skill of Anthropic's bio-research plugin, can impute either one. For RNA-only cells, accessibility comes from `model.get_accessibility_estimates()`. For ATAC-only cells, as when an ATAC-only dataset is being integrated, expression comes from `model.get_normalized_expression(modality="rna")`.

```python
imputed_atac = model.get_accessibility_estimates()
imputed_rna = model.get_normalized_expression(modality="rna")
```